Should a deduplication step remove the overlap between a unified-experience chat and the `cowork_remote` session it continued in? In a Claude Enterprise Compliance API export it should not. Most of the cloud work does appear in both places, but neither record is guaranteed to contain everything in the other, so both are retained. For retrieving the chat itself, cloud portion included, the endpoints to choose are the chat endpoints (Get chat messages) rather than the remote session endpoints.